Note the expiration date as soon as a new credential for your Claude Enterprise MCP tunnel arrives, since the connection drops shortly after that credential runs out. Putting the new value into use takes a fresh start: new pods for a Helm install, or an additional client container for a Docker Compose install. Both points come from the behavior of the tunnel client, the part of the tunnel stack that reads the connect token at startup and disconnects soon after expiry.